**`betaZodTool()`**

`betaZodTool()` is the recommended helper for the Claude TypeScript SDK's beta tool runner, the feature that handles the tool call and tool result loop for you. It describes each tool with a short schema written in Zod, a TypeScript library for declaring and validating the shape of data. Zod 3.25.0 or later is required, and a fresh install provides it.

```bash
npm install zod
```

```typescript
import { betaZodTool } from "@anthropic-ai/sdk/helpers/beta/zod";
```